**Comparison: environment variables and a flag added to Claude Code in 2.1.94 to 2.1.98**

Several additions to Claude Code in these versions work through the environment or the command line. They differ in who sets them and what they affect.

| Name | Version | Kind | Effect |
|---|---|---|---|
| `CLAUDE_CODE_USE_MANTLE=1` | 2.1.94 | Variable | Enables Amazon Bedrock powered by Mantle |
| `CLAUDE_CODE_PERFORCE_MODE` | 2.1.98 | Variable | Edit, Write and NotebookEdit fail on read-only files with a `p4 edit` hint |
| `CLAUDE_CODE_SUBPROCESS_ENV_SCRUB` | 2.1.98 (new behavior) | Variable | Subprocess sandboxing with PID namespace isolation, on Linux |
| `CLAUDE_CODE_SCRIPT_CAPS` | 2.1.98 | Variable | Limits script invocations per session |
| `--exclude-dynamic-system-prompt-sections` | 2.1.98 | Flag for print mode | Improves cross-user prompt caching |
| `TRACEPARENT` | 2.1.97 and 2.1.98 | Variable passed to subprocesses | Links child-process spans to the trace tree |

Most rows are switches that a user or administrator turns on. `TRACEPARENT` works the other way around: when OTEL (OpenTelemetry) tracing is enabled, subprocesses started by the Bash tool inherit this W3C variable, and the spans they produce are then parented correctly under Claude Code's own trace tree.

Three rows carry conditions worth remembering. The PID namespace isolation was added for Linux and applies when `CLAUDE_CODE_SUBPROCESS_ENV_SCRUB` is set. The caching flag was added to print mode. Perforce mode replaces a silent outcome with a visible one, because with the variable set the three editing tools stop at a read-only file instead of silently overwriting it.